**Stopping teammates that outlive the lead in tmux**

Teammates may still be running in tmux once the lead, the session that coordinates a Claude Code agent team, has ended. To stop them, first recall where you launched the lead. If you launched it from within tmux, closing the teammate panes in your own window is enough. If you launched it from outside tmux, the panes belong to a separate tmux server, so you need the `-L` flag to get to them, and the session to look for is named `claude-swarm`. Agent teams are experimental.